**`injection failed` on an AWS SigV4 connector**

`injection failed ("<connection name>")` is the start of the reason text on an HTTP 502 response from a Claude Tag custom connector of type **AWS SigV4**. It means Agent Proxy, which signs outbound AWS requests with the stored credential, couldn't sign this one. The troubleshooting entry "An AWS request fails after a successful sign-in" lists each cause the reason text names along with its fix, and those causes and fixes apply equally to a connector that stores an access key.